**Q: After I updated Claude Code, the auto mode configuration and plugin options I keep in my project's `.claude` folder seem to be ignored. What happened?**

Claude Code 2.1.207 stopped reading two kinds of settings from files that live inside the repository.

The first is `autoMode`, the setting for the auto permission mode. Auto mode no longer reads it from `.claude/settings.local.json`, so move it to `~/.claude/settings.json` in your home directory.

The second is `pluginConfigs`, which holds plugin option values. It is no longer read from the project-level `.claude/settings.json`. Only three places are honored for plugin option values: user settings, settings passed with `--settings`, and managed settings.